Pulling plain text out of a PDF, DOCX, XLSX, PPTX, RTF, or plain text/markdown/HTML file is the job of the doc-extract skill. Turning clinical notes into structured data, with span-level provenance and null-safety, is a different task and belongs to clinical-note-extract. Both skills are part of Claude for Healthcare, the single healthcare plugin that Anthropic publishes in the anthropics/healthcare GitHub repository.